**Making sure a token was meant for us, from this client, about someone**

Fatima operates the authorization server for a clinic-supplies ordering connector, published with the issuer `https://auth.example.com`. She wants to refuse a properly signed token that was addressed to a different service.

Enterprise Managed Auth, on Claude Team and Enterprise plans, covers this with three checks on the identity assertion, the signed JWT that Claude sends:

- **Audience:** `aud` is her authorization server's `issuer`, exactly as published, either as a string or as an array with one element.
- **Client:** the `client_id` claim equals the `client_id` of this token request.
- **Subject:** a `sub` claim is present.

Both `"aud": "https://auth.example.com"` and `"aud": ["https://auth.example.com"]` pass. An array with two entries does not, and neither does her MCP server's URL `https://mcp.example.com`. Fatima answers any of these failures with `invalid_grant`.